**Q: I want a "last successful sync" column for our Claude plugin marketplaces. Can I use `last_sync_ended_at`?**

It doesn't mean that. In the Plugins API, `last_sync_ended_at` is an RFC 3339 timestamp for the moment the most recently finished synchronization attempt ended, regardless of outcome. A failed attempt updates it just as a successful one does, so read `sync_status` before labeling anything a success.

Two special cases matter for your column. A repository marketplace on which no synchronization has run yet reports its creation time in this field, so a timestamp alone doesn't prove that a sync occurred. A marketplace that isn't synchronized from a repository, such as a `manual` one with uploaded Plugins, returns null. The field comes with each object from `GET /v1/organizations/plugin_marketplaces`.